`client.beta.organization.external_keys` is the Python SDK accessor for customer-managed encryption key (CMEK) external keys in the Claude Admin API. Its REST path is `/v1/organizations/external_keys`, and its methods are `create` and `validate`. Most Admin API resources have a matching command under `ant beta:organization`, but no `ant` CLI command is listed for external keys.